**Question:** Where do the URLs that web fetch is allowed to open come from, and can I narrow that down?

**Answer:** Use `url_sources`. On the web fetch tool `web_fetch_20250910` in the Claude API beta Messages endpoint, this optional parameter controls which sources contribute to the set of URLs the tool may fetch. It has three optional keys: `client_tool_results` for the results of client tools, `server_tool_results` for the results of server tools, and `user_input` for URLs in user messages. If you omit `url_sources`, every source contributes.

Here, only URLs from user messages are fetchable:

```json
{
  "type": "web_fetch_20250910",
  "name": "web_fetch",
  "url_sources": {
    "client_tool_results": {"type": "none"},
    "server_tool_results": {"type": "none"},
    "user_input": {"type": "all"}
  }
}
```